**Q: My sync job polls hourly with `created_at` filters and misses older sessions that became active again. What should it use?**

Filter on `updated_at.gte`. On the Claude Compliance API's `GET /v1/compliance/apps/sessions/local`, it returns sessions whose last inference call is at or after the given time, which suits polling for activity since a previous pass. It is the only `updated_at` filter, and it takes an RFC 3339 timestamp with a required UTC offset.

```bash
curl "https://api.anthropic.com/v1/compliance/apps/sessions/local?updated_at.gte=2026-07-09T10:00:00-04:00" \
    -H 'anthropic-version: 2026-10-21' \
    -H "Authorization: Bearer $ANTHROPIC_COMPLIANCE_API_KEY"
```

It combines with the `created_at` filters, which apply to a session's first call, and changes neither ordering nor pagination. A session that becomes active later can only enter the result, never leave it.